# Troubleshooting upstream `headers:` on the Claude apps gateway

An upstream in the Claude apps gateway's `gateway.yaml` is a model provider that the gateway forwards requests to. Its optional `headers:` map (Claude Code v2.1.277 or later on every gateway replica) adds fixed headers to those requests, usually for a proxy that you operate in front of the provider.

## The gateway refuses to start and the error names a header

You used a name that the gateway reserves. Rename the header shown in the startup error. Reserved names include `authorization`, `x-api-key`, `host`, `content-type`, and `user-agent`, along with anything that begins with `anthropic-`, `x-goog-`, `x-amz-`, or `x-amzn-`.

## The gateway stops starting after you move a token into a variable

A header value can come from an environment variable, as in `x-proxy-token: ${PROXY_TOKEN}`, or from a file through `${file:/path}`. When a `${VAR}` resolves to an empty value, startup fails. Check the variable in the gateway's environment.

## Some Amazon Bedrock requests reach the proxy without the headers

This is expected for Bedrock's `CountTokens` call, which the gateway makes for `/v1/messages/count_tokens` and for a request the client abandoned. That call never carries `headers:`. Configure the proxy to pass `/model/{id}/count-tokens` without them. The Workload Identity Federation token exchange also goes out without the headers.

## The proxy edits or drops the headers on an AWS upstream

Stop it from doing so when the upstream signs requests with AWS SigV4, the AWS request signature. On an Amazon Bedrock or Claude Platform on AWS upstream that signs this way, the static headers are part of the signature, and the proxy must forward them unchanged.